**Do I need to track down and upload a structure file myself before Claude can show me a protein?**

You can ask Claude for the file instead. With Claude Science added to Claude, request a structure, molecule, alignment or genome file in your chat. For example:

> Get the structure of human hemoglobin as a PDB file.

When the file arrives in Claude's answer, select it on a computer and it opens in an interactive viewer beside the conversation. The same approach works for small molecules, sequence alignments and genome tracks, each with controls suited to it. If a file is over 10 MB and opens as text, ask Claude for a smaller one, such as a single region of the genome.